**Gateway-style connectors and artifact tool names**

A gateway-style connector exposes only a few tools of its own, with individual tools sitting behind it. A Claude Code artifact (a web page published to claude.ai) can end up naming those individual tools. When a page calls tool names its MCP connector doesn't expose, the affected sections stay empty for everyone, the publisher included. Ask Claude to fix the tool names the page calls and publish it again. Connector calls from artifacts need Claude Code v2.1.209 or later and a Pro, Max, Ultra, Team, or Enterprise plan.